**A new workspace is addressed by ID, not by the name you chose**

`"Production"` is the name given at creation, but adding a user to that Anthropic workspace calls for its ID. No separate lookup is needed, because the creation response includes it. In Python, assign `ws = client.beta.organization.workspaces.create(name="Production")` and pass the `id` attribute on to the Claude Admin API's membership method: `client.beta.organization.workspaces.members.add(ws.id, user_id="user_...", workspace_role="workspace_developer")`. That user then joins the workspace with the `workspace_developer` role.